**The client secret helper script for Box: what it is for**

The client secret helper script is a script on each Claude Desktop device that supplies the OAuth client secret for Box in third-party inference deployments. Box's MCP server requires an OAuth client created by a Box admin, and Box's token endpoint requires the secret belonging to that client. The Enterprise Admin Console stores client secrets only for Google Desktop-app clients, so the Box secret is provided on the device by this script.